**Model Context Protocol (MCP)**

The Model Context Protocol, abbreviated MCP, connects Claude to outside services and data. With MCP, the developer doesn't have to define and run every tool personally. This makes it relevant to anyone building an agent that uses tools with Anthropic's Messages API who wants Claude to reach external systems without writing a definition for, and operating, each individual tool.